**My OAuth library always adds `token_type_hint` when revoking. Will Claude's auth server reject it?**

It won't. In Claude Platform OAuth, a Beta Service that might not be suitable for production use, `auth.claude.com` accepts `token_type_hint` and then ignores it. What matters is the rest of the body. `POST` to the revocation endpoint with your client authentication parameters and exactly one target: `token`, `connection_id`, or `user_profile_id`. The endpoint therefore takes connection IDs and user profile IDs as well as tokens.

```bash
curl -X POST https://auth.claude.com/v1/oauth/revoke \
  -H "Content-Type: application/x-www-form-urlencoded" \
  --data-urlencode "client_id=$CLIENT_ID" \
  --data-urlencode "client_assertion_type=urn:ietf:params:oauth:client-assertion-type:jwt-bearer" \
  --data-urlencode "client_assertion=$CLIENT_ASSERTION" \
  --data-urlencode "connection_id=ocon_01HV9Z"
```

The `client_assertion` is a JWT that your identity provider issues and signs.